A successful Compliance API response may report a remaining count that is not the shared budget's. Where a call is subject to both the parent organization's shared limit and a lower specific limit, the `anthropic-ratelimit-requests-*` headers show the one with fewer requests left, or, after a refusal by either, the one that refused. This reporting applies to the Security posture endpoint and to listing remote, cloud-run sessions with `order_by=updated_at`.